Looking for somewhere to switch on caching, an engineer automating a legacy desktop scheduling program for a construction firm spots the per-member settings of the computer use toolset. Putting the marker on just one member there seems tidy.

The Claude API doesn't accept it in that spot. `cache_control`, the marker that sets a prompt cache breakpoint, can't go inside a member's `configs` entry in the computer use toolset, and the browser use toolset has the same restriction. The members of each toolset are loaded together as one definition, so a single member isn't a place where the cached prefix can end.

The fix is to move `cache_control: {"type": "ephemeral"}` up to the toolset entry itself. The breakpoint then falls after the toolset's definition.